**`pathlib.Path.resolve()` and `relative_to()` for memory tool paths**

Python's `pathlib.Path.resolve()` and `relative_to()` are examples of built-in path security utilities suited to a handler for the Claude API's memory tool. They put a requested path in canonical form and confirm that it is still inside the memory directory. The other recommended checks are a `/memories` prefix test, rejection of traversal patterns such as `../` and `..\\`, and watching for the URL-encoded form `%2e%2e%2f`.

```python
from pathlib import Path

ROOT = Path("/memories").resolve()

def validate(path: str) -> Path:
    if not path.startswith("/memories"):
        raise ValueError("Path must start with /memories")
    if any(s in path.lower() for s in ("../", "..\\", "%2e%2e%2f")):
        raise ValueError("Traversal sequence rejected")
    resolved = Path(path).resolve()
    resolved.relative_to(ROOT)
    return resolved
```